**When I upload to the Claude Files API from Go, do I give it a path string? And where do the filename and the content type go?**

You pass a reader, not a path. In the Anthropic Go SDK, the `File` field of `anthropic.FileUploadParams` takes an `io.Reader`, such as a file opened with `os.Open`. To attach a filename and content type for the multipart encoding of the upload, wrap the reader with the `anthropic.File` helper. Its arguments are the reader, the filename and the content type, in that order:

```go
f, _ := os.Open("./upload_me.txt")
defer f.Close()

meta, err := client.Files.Upload(ctx, anthropic.FileUploadParams{
    File: anthropic.File(f, "upload_me.txt", "text/plain"),
})
```

This header-free `client.Files` call requires Go SDK 1.65.0 or later.